Yarn 1.x does not apply npm's `libc` field, and this affects how the TypeScript Agent SDK installs on Linux. With Yarn 1.x, or any other package manager that ignores the field, you get both the glibc and the musl platform packages, each carrying a native Claude Code binary for a different C library. The install size roughly doubles. On Agent SDK v0.2.141 or later, the SDK still launches the correct variant.